# Data handling of mid-conversation system messages

Claude's Messages API lets a developer insert an operator instruction partway through a conversation by adding a message whose `role` is `"system"` to the `messages` array. These entries are called mid-conversation system messages. The questions below cover how their data is treated.

**Does the feature create anything that persists on the server?**
No. Nothing is stored server-side after the response. The feature is a request-shape capability of the Messages API, meaning that it concerns the form a request can take, and the messages go through the standard inference path.

**Is it eligible for zero data retention?**
Yes. Mid-conversation system messages are eligible for zero data retention (ZDR). The eligibility carries a condition: restrictions apply to Covered Models. A statement of the feature's ZDR status is incomplete if it drops that qualifier.

**What about HIPAA?**
The status for HIPAA is also "Eligible".

**Which endpoint do these statuses describe?**
The applicable endpoint is `/v1/messages` with `role: "system"` messages. Both the ZDR status and the HIPAA status are stated for that endpoint used in that way.

**Is data handling the same question as availability?**
They are separate checks. Eligibility for ZDR and HIPAA describes how the data is treated, while availability determines whether a given model on a given platform accepts the message at all. Mid-conversation system messages are available on select models only, so the model list for the platform in use still has to be confirmed. On an unsupported model, the options are migrating to a supported one or using the top-level `system` field.